`.claude/CLAUDE.md` is a file in the example Claude Code config that Anthropic publishes in the GitHub repository anthropics/cwc-long-running-agents. It sits beside the hook scripts in the `.claude/` folder and lays down three conventions for a long-running agent. These are a progress-file convention, a one-feature-at-a-time rule, and proof-before-passing, meaning that proof comes before anything is marked as passing.